**Q: I found an old report from the Claude Security plugin for Claude Code. How can I tell which version of the code it describes?**

A: Check the revision stamp in the report directory, a file named `CLAUDE-SECURITY-REVISION-<sha12>.json`. It records which commit was scanned, the effort level the scan ran at, the severity counts and how thoroughly the run was verified. The filename itself holds one more signal: it carries `-dirty` when uncommitted changes were part of the scanned tree. The stamp keeps a report tied to the code it describes.